Players testing a text adventure game complain that the narrator forgets things. One picks up a lantern, enters a cave on the next turn, and is told there is no light. The developer's Python code sends Claude only the newest player command.

The cause is that the Claude Messages API is stateless: a request does not carry over earlier turns on its own. Unless a message thread is used, the full conversation history has to be sent each time. With the Anthropic Python SDK, the history goes in `messages`:

```python
import anthropic

client = anthropic.Anthropic()
response = client.messages.create(
    model="claude-opus-5-6",
    max_tokens=16000,
    messages=[
        {"role": "user", "content": "I pick up the lantern."},
        {"role": "assistant", "content": "You now hold a brass lantern."},
        {"role": "user", "content": "I enter the cave."},
    ],
)
```

The cave request now includes the lantern exchange.